**I'm filling in a model dropdown for our internal Claude Managed Agents dashboard. What are the exact IDs for the 5-series, previews included?**

Claude Managed Agents (beta) supports fourteen 5-series and preview models, grouped here by family:

- Fable: `claude-fable-5-2`, `claude-fable-5-1`, `claude-fable-5`
- Mythos: `claude-mythos-5-2`, `claude-mythos-5-1`, `claude-mythos-5`, `claude-mythos-preview`
- Opus: `claude-opus-5-6`, `claude-opus-5-5`, `claude-opus-5`
- Sonnet: `claude-sonnet-5-6`, `claude-sonnet-5-5`, `claude-sonnet-5`
- Haiku: `claude-haiku-5-5`

The ID that a user picks goes in the `model` field of the agent definition. Managed Agents also supports several 4-series models, which would need their own entries if your dropdown is meant to be complete.